# Scheduling an MCP tunnel install around token expiry

A team on Claude Enterprise plans a Helm install of its MCP tunnel stack for a Thursday, and the Owner is only available on Monday. The plan below follows from how the tunnel's tokens behave.

**The week before: choose the certificate option.** The team has one cluster, and neither own-certificate option fits, so it takes the setup token option. The stack's setup component will create the certificate authority (CA) and the server certificate for the proxy, `mcp-proxy`, then add the CA through the tunnel certificate API, which is in beta. The CA key will be in the deployment. The engineer tells the Owner that a setup token is needed.

**Also the week before: clear the blockers.** The Owner confirms that API key creation is turned on, since the tunnel's tokens can't be created otherwise. The organization must be on the Enterprise plan, be in a supported region, and have obtained access to MCP tunnels from its Anthropic account team.

**Monday: create both tokens.**

- The *setup token* allows whoever holds it to add or revoke a CA on the tunnel. Left at its default, it expires after 1 day, well before Thursday. The Owner selects 7 days under **Expires in**.
- The *connect token* allows any tunnel client that connects with it to receive any request for the tunnel. The Owner selects its lifetime under **Expires in** and records the expiry date for tracking.

Neither token is shown a second time, so the Owner copies each one at creation and sends both through the organization's secrets manager.

**Thursday: install.** The engineer collects the tokens and deploys within the setup token's 7 days.